School is out for the summer, and the homework-reminder app that a small team maintains has nothing to remind anyone about until term resumes. Its Claude agent still goes off on a timetable. The developer's first thought is to delete the file that describes the job and restore it from Git later.

A gentler option exists. The job is a scheduled deployment in Claude Managed Agents, and a scheduled deployment can be paused, which matches a temporary break.

The deletion plan leads somewhere else. The team manages resources as files with `ant apply` (`ant` CLI 1.30.0 or later), whose `--prune` flag removes resources that are in the lockfile `claude-lock.json` but no longer declared in a file. Deleting the file and applying with `--prune` is how to remove a deployment the team is finished with. For a holiday, pausing is the better fit.